**Q: I just made my first hookify rule. I need to restart before it kicks in, don't I?**

No restart is needed. With Anthropic's hookify plugin, a new rule takes effect on the very next tool use, so you can test it right away. Say you created a rule with `/hookify Warn me when I use rm -rf commands`. Ask Claude to run a command that should trigger it:

```
Run rm -rf /tmp/test
```

You should see the warning message immediately. Turning rules on and off also works without restarting. You can do that by running `/hookify:configure` or by setting `enabled: false` or `enabled: true` in the rule's `.local.md` file.